Creating anything new in AWS takes a week of tickets at the company behind a flashcard generator, so its developer asks whether a key the team already owns could serve for Claude.

It can. Customer-managed encryption keys (CMEK) don't demand a freshly created AWS KMS key: an existing one is usable once its key policy is replaced with the CMEK policy, which grants Anthropic's IAM role access.

One case needs extra care. When the key already protects Claude data, the replacement policy must include one additional statement. The developer should therefore find out whether the key is already in use with Claude before swapping the policy.

She also wants the key tied to the flashcard workspace only. The policy supports that: listing the compartment IDs of specific workspaces limits the key to them. The `kms:EncryptionContext:anthropic:org_uuid` condition still has to stay, or verification fails.